To confirm that a member of a Claude Enterprise organization was fully signed out of every session, an owner can download the audit log export in claude.ai and look for the sign-out entry. Whether the sign-out came from the beta Admin API request or from someone using the **Sign out everywhere** action, a completed one carries a single event name: `org_user_trusted_devices_revoked`.